**Q: Our old internal-tools vendor has a server that my Claude Code cloud session can't talk to. `curl` says `handshake failure`. Do I need to reinstall `curl` or change something in the environment?**

Look at the server first. In an Anthropic-hosted Claude Code cloud session, a `handshake failure` from a preinstalled tool such as `curl` can mean that the server it connects to offers only outdated encryption. Ask whoever runs that server, your vendor in this case, to check its encryption and update it.

This is a different error from `CONNECT tunnel failed, response 403`. That message calls for checking whether the cloud environment's network access allows the host.